**What a million tokens cost on October 16, 2026**

A million output tokens on the Claude API listed at $20.00 for Claude Opus 5.5, $10.00 for Claude Sonnet 5.5 and $0.50 for Claude Haiku 5.5 on October 16, 2026. Input, in the same model order, was $4.00, $2.00 and $0.10 per million. Writing to the prompt cache cost $5.00, $2.50 and $0.125, while reading from it cost $0.20, $0.10 and $0.01. These twelve figures make up the price table that the Claude Cookbook's latency optimization notebook uses to attach a dollar cost to the configurations it tests.